**The `accept`, `decline`, and `cancel` actions in MCP elicitation**

`accept`, `decline`, and `cancel` are the three actions that represent a user's response to an elicitation request, which is a Model Context Protocol (MCP) server's request for user input. `accept` means the user provided the information through UI controls such as text fields, dropdowns, or checkboxes. `decline` means the user explicitly refused. `cancel` means the user dismissed the request without choosing. In protocol version `2026-07-28`, an accepted form appears in the retried request like this:

```json
"inputResponses": {
  "bookingConfirmation": {
    "action": "accept",
    "content": { "confirmBooking": true }
  }
}
```